**Linking related tool calls on an MCP server**

When one tool on an MCP (Model Context Protocol) server depends on a record that another tool created, such as a cart that later receives items, something has to connect the two calls. Developers can't expect the current protocol version to group those calls for them. The grouping feature, called an MCP session, existed in older versions of MCP and is absent from the current one. The server's own design therefore has to show which of Claude's tool calls go together, for example by returning an ID for each new record and accepting that ID as an input later.